"Based on the confirmation received, your order O1 has been successfully cancelled. Please let me know if there is anything else I can assist you with." Claude composed this reply in the sample run of the April 3, 2024 Claude Cookbook recipe on customer service agents, which uses Python, the `anthropic` SDK and `claude-opus-5-5`. No tool supplied that sentence. The result returned to Claude was a single boolean, shown in the output as `true` and sent back in this block:

```python
{
    "type": "tool_result",
    "tool_use_id": tool_use.id,
    "content": str(tool_result),
}
```

The boolean came from the recipe's simulated `cancel_order` function.